Standard OIDC discovery (OIDC stands for OpenID Connect) lets Anthropic validate Google-signed identity tokens directly during Workload Identity Federation (WIF) to the Claude API. The tokens name `https://accounts.google.com` as their issuer, and Google publishes that issuer's discovery document publicly. Validation therefore calls for no extra Google Cloud configuration. On the Anthropic side, the federation issuer is registered in discovery mode:

```json
{
  "name": "gcp",
  "issuer_url": "https://accounts.google.com",
  "jwks": { "type": "discovery" }
}
```